`AudioCapture::OnUserAudio` handles per-user audio in the Zoom plugin's Raw Audio Capture example for the Zoom Video SDK on Windows. It returns if either the `AudioRawData` pointer or the `IZoomVideoSDKUser` pointer is null. Otherwise it only prints the name from `user->getUserName()` with `std::wcout`. No audio is saved, although a comment notes that it could write separate files per user.

```cpp
void AudioCapture::OnUserAudio(AudioRawData* data, IZoomVideoSDKUser* user) {
    if (!data || !user) return;
    
    // Process per-user audio
    // Could write to separate files per user
    std::wcout << L"Audio from: " << user->getUserName() << std::endl;
}
```